After one eval run, a regex-helper tool's candidate Claude configuration squeaked past the required score, and the developer is ready to drop every costlier option from the plan.

That step should wait for a second run. In the model × effort cost walk on the Claude API, promoting a cell (one tier at one effort level) to incumbent sets c*, the cost that all later probes must be projected to beat. When the margin over the pre-registered quality floor is inside the noise bar, the variation seen across baseline repeats, promotion requires n >= 2 runs. A lucky pass sets c* and prunes the true winner, and the final confirm catches the error only after the pruned cells are gone. In one measured case, a winner that passed at 11 of 20 later drew 6 of 20 on the identical configuration.